Whether a job can be priced in the Claude for Manufacturing plugin depends on the state of each rate. A rate that is not set blocks the line it feeds. The other three states price the job: set in environment (only the variable's name is recorded, never its value), confirmed in profile (with the giver and date), and placeholder, whose result is labelled "placeholder rate — not confirmed". An example of a confirmed line:

```markdown
- **Labor rate:** confirmed 71.00/hr - given by Pat Doyle, 2026-10-02
```

Each rate's single state is recorded under `### Commercial rates`.